# Reading a Deny policy field by field: the ZDR feature lockdown on Claude Platform on AWS

Every API route of Claude Platform on AWS maps to an AWS IAM action with the prefix `aws-external-anthropic`. The policy below is meant for a workspace that handles Zero Data Retention (ZDR) data that must not persist server-side.

```json
{
  "Version": "2012-10-17",
  "Statement": [
    {
      "Effect": "Deny",
      "Action": [
        "aws-external-anthropic:CreateBatchInference",
        "aws-external-anthropic:CreateFile"
      ],
      "Resource": "arn:aws:aws-external-anthropic:us-west-2:123456789012:workspace/wrkspc_01AbCdEf23GhIj"
    }
  ]
}
```

**`Effect`.** The value is `Deny`, and no other statement is present. A policy made only of Deny statements grants no permissions, so this one has to be attached alongside an Allow policy. Two suitable partners are the AWS managed policy `AnthropicInferenceAccess` and a custom policy that grants synchronous inference on a single workspace.

**`Action`.** `CreateBatchInference` authorizes `POST /v1/messages/batches`, and `CreateFile` authorizes `POST /v1/files`. Denying the pair stops batch processing and file upload. Only creation is blocked: the other file and batch actions, such as `GetFile` or `ListBatchInferences`, are not denied unless they are listed as well.

**What `Action` omits.** `CreateInference`, the action behind `POST /v1/messages`, is absent from the list. Synchronous inference therefore stays available on the workspace, provided that the accompanying Allow policy grants it to the principal.

**`Resource`.** The statement names one workspace by its ARN instead of using `*`. The ARN format is `arn:aws:aws-external-anthropic:{region}:{account-id}:workspace/{workspace-id}`. The region matches the region that the workspace is bound to, and the final segment is the `wrkspc_...` ID that is also passed in the `anthropic-workspace-id` header.